# Design Review: A File-Editing Agent on the Claude API

**Proposal under review:** an agent in which Claude adds routes to a Python file. The draft gives Claude a way to update files, and nothing in its tools or instructions leads Claude to look at a file first.

**Comment 1: the draft leaves Claude blind.** Claude has no view of its working environment unless the agent supplies one. It needs to observe and understand the results of its actions to work effectively. This idea is called environment inspection, and it is frequently missed in agent designs.

**Comment 2: add reading before writing.** Claude needs to understand a file's current contents before it modifies that file. The rule may look obvious, but it is a pattern to follow always when building agents that perform file operations. Please provide a way to read files and instruct Claude to use it ahead of any modification.

**Comment 3: the sequence we want.** Take a request to add an "/items" route. In a well-built run, Claude starts by reading `main.py`, 31 lines in this example, to learn how the existing code is structured. Only after that does it update the file, with 5 additions that define a `get_items` function. Because the read came first, the new route goes in safely and existing functionality is not broken.

**Comment 4: a question for every action.** Go through each action this agent can take and ask, "How will Claude know if this action worked?" Where there is no answer, add tools and instructions that let Claude observe the result. The same question applies if the agent later works with APIs or user interfaces as well as files.

**Outcome:** changes requested.